`Anthropic::Client.new(api_key: "your-api-key")` builds an Anthropic Ruby SDK client around a key that the caller supplies explicitly.

```ruby
client = Anthropic::Client.new(api_key: "your-api-key")
```

Its purpose is narrow: it is for cases in which a specific Claude API key has to be injected. Outside those cases a key should not be hardcoded. The default constructor, `Anthropic::Client.new` with no arguments, resolves credentials from the environment and is the preferred choice for local development.